An IP lawyer who needs to write a DMCA takedown notice, sort out one that arrived, or prepare a §512(g) counter-notice can do each with one command in Anthropic's anthropics/claude-for-legal repository. The command takes a flag for the task, optionally followed by context or a path to the incoming notice, as its hint shows: `<--send | --respond | --counter> [context or path to incoming notice]`. Running `/ip-legal:takedown --respond ~/Downloads/youtube-takedown-notice.pdf`, for instance, triages a received notice. This is the takedown skill of the ip-legal plugin, also titled the IP Counsel Plugin.